Anthropic's warehouse skill skeleton appears in the appendix of the article "How Anthropic enables self-service data analytics with Claude," dated June 3, 2026. It reproduces the structure of the real file behind Anthropic's main warehouse skill, with internal specifics swapped for bracketed placeholders such as `[warehouse]` and `[owning team]`. In its Description section, the skill calls itself "the single source of truth for safe and effective [warehouse] querying" and notes that other skills reference it for query execution guidance. The authors say the skeleton shows which kinds of sections they found worth writing down and is not meant to be copied verbatim.